A freight company's engineer has a shipment-delay explainer built on the Messages API through Claude Platform on AWS. He plans to rebuild it in Managed Agents and worries about losing control over how much work Claude puts into each answer.

He keeps that control, because the effort parameter, which sets how many tokens Claude spends, covers identical models in both APIs on Claude Platform on AWS. They are Claude Fable 5.2, Claude Fable 5.1, Claude Fable 5, Claude Opus 5.6, Claude Opus 5.5, Claude Opus 5, Claude Opus 4.8, Claude Opus 4.7, Claude Opus 4.6, Claude Opus 4.5, Claude Sonnet 5.6, Claude Sonnet 5.5, Claude Sonnet 5, Claude Sonnet 4.6 and Claude Haiku 5.5. No Claude Mythos model is included.

What changes is the location: `output_config.effort` on the request becomes `effort` on the agent's model object or in a session's model override.